A marketing director, Hannah, wants customer testimonials in next month's ads. A colleague ran the idea through an automated review and forwarded the result, and Hannah asks whether she can treat it as legal clearance and book the placements.

She cannot. The review came from `/compliance-check`, a skill in Anthropic's Legal Productivity Plugin (GitHub repository anthropics/knowledge-work-plugins), and the skill sets its own limits: "This command assists with legal workflows but does not provide legal advice." It asks for two follow-up steps. Compliance assessments should be reviewed by qualified legal professionals. And because regulatory requirements change frequently, current requirements should always be verified with authoritative sources.

For Hannah, that means sending the output to a qualified lawyer and having the requirements it names checked against authoritative sources before she relies on it.